An oncology clinic's documentation specialist notices that many breast cancer charts carry the same code. He suspects that coders stop at a general entry when a more detailed one exists, but scrolling through code lists makes the levels hard to see.

Asking for a code hierarchy through the ICD-10 connector in Claude answers this. The connector gives Claude the 2026 ICD-10-CM diagnosis codes, and its `get_hierarchy` tool returns the full family tree under a category prefix, with parent-child relationships. After connecting ICD-10 Codes from the connectors directory, he can write:

"Show me the hierarchy of breast cancer diagnosis codes to identify if we're using the most specific code"

He then compares the charted code with the codes beneath it in the tree. The position matters because category headers, the shorter codes that only group other codes, are not valid for billing. Only fully specified codes are.